**`stream_turn` and `update_memory`**

`stream_turn` and `update_memory` are the `ShoppingAgent` methods that a host calls for each turn in the anthropics/commerce-agents package `shopping_agent_runtime`. `stream_turn` takes the messages, a `ShoppingSessionContext` and a `ShoppingSessionState`, and yields events that the host passes through `to_sse` from `commerce_common.streaming`. The state holds provenance and cart state and is kept per session. `update_memory` is called after the reply, and its extraction runs on `memory_model`.

```python
state = ShoppingSessionState()                # keep per session: provenance and cart state
session = ShoppingSessionContext(session_id=sid, user_id=uid)
async for event in agent.stream_turn(messages, session, state):
    send(to_sse(event))
await agent.update_memory(messages, session)  # after the reply; extraction runs on memory_model
```